A textile designer knows a good pattern when she sees one, but her only test is "it feels right." She has nothing written down to measure a result against.

Claude Academy's AI Fluency for Creative Work course takes this up in the lesson that follows "The 4D Framework." That lesson puts the inner loop to work on the learner's own practice. The inner loop is the pairing of Description and Discernment, two of the four AI Fluency competencies. She describes three things: what she makes, how she makes it, and how she works. She then converts those descriptions into standards she can evaluate against. Before starting, she should do the exercise in "The 4D Framework," since the next lessons build directly on it.